**Managing consumer routing profiles in Zoom Contact Center**

Reading, changing or removing one consumer routing profile in Zoom Contact Center depends on its ID: GET, PATCH and DELETE respectively go to `/contact_center/consumer_routing_profiles/{consumerRoutingProfileId}`. Seeing the list of profiles or adding a new one needs no ID in the path. According to the endpoint inventory of the partner-built Zoom plugin (anthropics/knowledge-work-plugins), listing uses GET and creation uses POST on `/contact_center/consumer_routing_profiles`.